A parent in Ohio on a Pro plan retypes every practice date from the soccer schedule into her Mac's calendar and wants Claude to do it.

Calendar and Reminders in Claude Duet for Mac handle this on Pro, Max, and Ultra plans in the United States. After she allows it, Claude can read, add, change, and delete events and reminders on her Mac. Settings > This Mac controls whether it asks first.

Even with Always chosen, Claude still asks before:

- Deleting
- Changing more than five items at once
- Changing an event with invitees
- Changing a whole repeating series

It can also ask when the chat isn't on screen, such as for a message sent from her phone.